**I never remember cron syntax. What do I use for common schedules with Claude Code's in-session tasks, like weekday mornings?**

Weekdays at 9am local time is `0 9 * * 1-5`. Claude schedules session-scoped tasks with the `CronCreate` tool, whose fields read `minute hour day-of-month month day-of-week`. Some common expressions:

- Every 5 minutes: `*/5 * * * *`
- Every hour on the hour: `0 * * * *`
- Every hour at 7 minutes past: `7 * * * *`
- Every day at 9am local: `0 9 * * *`
- March 15 at 2:30pm local: `30 14 15 3 *`

"Local" means the time zone of the machine or container running Claude Code. Jitter, a timing offset Claude Code adds, can move the actual start away from the written time.